Creating a credential vault with `POST /v1/vaults` or removing one with `DELETE /v1/vaults/{vault_id}` on Claude Models on Google Cloud (Anthropic managed) takes the Claude User or Claude Admin IAM role. These roles supply `vaults.create` and `vaults.delete`, along with `vaults.update`, `vaults.archive` and `vaults.verify`. Reading and listing vaults is open to all three predefined roles, Claude Viewer (`roles/claude.viewer`) included, through `vaults.get` and `vaults.list`.